**Claude Code let me share the session without complaint. Doesn't that mean it was checked and is safe?**

No. The server does block sharing for Claude Code cloud and Remote Control sessions in some cases, but being allowed to share tells you nothing certain about the contents. A session that the server lets through can still hold sensitive material, such as a token in command output or an email that a connector returned. The check is yours to make: read the session in the **Verbose** view, which expands tool calls, before you send a link. When you find something that recipients shouldn't see, keep the session's visibility at **Private**, or set it back to **Private** if you have already shared it.